At 3 a.m., an on-call responder sees signs of an intruder and isn't sure whether she may act alone or must wake an executive. Anthropic's Michael Moore advises settling this in advance in "Seven security projects for defenders to start now" (December 18, 2026). Teams should decide and document which containment actions run automatically, which the on-call responder can take alone, and which need escalation. Revoking a session or isolating a laptop is easy to reverse, so both are good candidates for automation. Shutting down a revenue system is a business decision, which the business should make before the incident, with the thresholds recorded. Moore also divides the labor. Agents are well suited to gathering evidence, building timelines, and drafting updates, while people should still own the major containment calls, disclosure, and what customers are told.